# Runbook: session setup scripts in PHP and Ruby after API version 2026-10-21

**Scope.** This runbook covers scripts that add a file resource to a Claude Managed Agents session (beta namespace) and then send the first user message, using the PHP SDK for API version 2026-10-21 or Ruby SDK v2. In these releases a required `type` with a single possible value is a constant rather than an enum.

**Step 1: the resource call.** In PHP, `$client->beta->sessions->resources->add()` uses `'file'` when `type` is absent, so the simplest edit is to remove the argument. If you keep it, pass a string, because an enum case is no longer accepted. In Ruby, `client.beta.sessions.resources.add` has a default for `type:` and the keyword is optional.

**Step 2: the text block in PHP.** Remove `type` from `with()`:

```php
// Throws "Unknown named parameter"
ManagedAgentsTextBlock::with(text: 'Hello Claude!', type: Type::TEXT);

// Works
ManagedAgentsTextBlock::with(text: 'Hello Claude!');
```

For calls without argument names, recount the positions, since whatever came after `type` is now one slot earlier.

**Step 3: the message in Ruby.** Do not carry the deletions over to hashes. The event and its content block each keep `type`:

```ruby
client.beta.sessions.events.send_(
  session.id,
  events: [{type: "user.message", content: [{type: "text", text: "Hello Claude!"}]}]
)
```

**Step 4: Ruby static checks.** If Sorbet flags `.new(type: "text")`, change the value to `:text` or delete the keyword. The field is now a `Symbol`, and `Type::OrSymbol` (the alias that tolerated a `String`) was removed together with `Type::TaggedSymbol`. In RBS signatures, replace a class's `type_` alias with the literal, for example `:text`.